**Q: Is there an Anthropic course on using Claude for science? How much time would it take, and do I get a certificate for my CV?**

Claude Academy has one called AI Fluency for Scientists, currently in beta. It is a structured program that teaches scientists to approach their work in an AI-fluent way. The course contains 40 lessons and takes about 3 hours in total. It does not offer a completion badge. What you take away is practical: the skills from the lessons and the things you build along the way, such as a workspace where Claude already knows your research.